Four steps take Claude from a request about quarterly results to a finished earnings update: gathering information, verifying timeliness, loading the earnings analysis skill, and delivering output. The order places the freshness check ahead of any analysis or report writing. This sequence is the workflow of the earnings command, found in the equity-research vertical plugin of Anthropic's GitHub repository anthropics/financial-services.